A person who adds your connector in Claude may not get a full-size desktop window for the steps on your site. They could be reading your terms or looking for the allow button on a phone, or in a small browser window. Confirm that your authorization server's pages still work under those conditions. This size check is part of building sign-up with Claude from a connector, which is a Beta Service.